Continuation cleanup for fallback credit (Claude Messages API beta `fallback-credit-2026-07-01`) has two steps, applied to refused content before it's resent as the final assistant message. Tool calls lacking a result are removed first, and trailing whitespace is trimmed second. In the Python SDK, the trim applies only if blocks remain and the last one is `text`:

```python
def continuation(content: list[BetaContentBlock]) -> BetaMessageParam:
    blocks = [block for block in content if block.type != "tool_use"]
    if blocks and blocks[-1].type == "text":
        blocks[-1] = blocks[-1].model_copy(update={"text": blocks[-1].text.rstrip()})
    return {"role": "assistant", "content": blocks}
```